Tomás attached a budget sheet to a chat in the morning, corrected two figures in the original file at lunch, and then saw Claude quote the corrected numbers without a new upload. He had assumed the attachment was a frozen snapshot.

In Claude Desktop on third-party (3P), a Chat conversation keeps its attachments in the `uploads/` folder of its working directory, as copies or as hard links. A hard link is a second name for the same file data on disk. The app hard-links attachments where the filesystem allows it, so edits made to the original file while the conversation is open can be visible to the conversation.

The behavior depends on the filesystem, and an attachment may be a plain copy. Tomás shouldn't count on edits coming through, and shouldn't treat an attachment as fixed while he edits the original.